# One fingerprint command, two jobs on a Claude Enterprise MCP tunnel

Teams that bring their own certificates to an MCP tunnel use the same line at two moments. Run in the directory that holds `ca.crt`, it prints the SHA-256 fingerprint of the certificate authority (CA) certificate:

```bash
openssl x509 -in ca.crt -noout -fingerprint -sha256 | cut -d= -f2 | tr -d : | tr A-F a-f
```

## Job 1: was the right file added?

Adding a CA needs OpenSSL 3, an Owner, and `ca.crt` from a CA that is dedicated to the tunnel and meets the CA certificate requirements. You send the file and keep the CA key secret. An Owner or Primary Owner opens the tunnel's page from **Organization settings > Tunnels** in claude.ai and chooses **Add certificate**. The Owner then copies the full fingerprint from the new row for comparison with yours. After a mismatch, only that row is revoked, and the file is added again. Revoking a CA that is in use makes requests fail.

## Job 2: is the CA still active?

When you check a server certificate, the OpenSSL commands see nothing beyond local files. An Owner therefore looks for the fingerprint under **Certificates** on the tunnel's page first. The lookup may be skipped only if the CA was added earlier in the same task.

| What the Owner finds | Action |
|---|---|
| The CA is active | Go on to check the certificate and its key |
| The CA was never added | Add the CA |
| The CA was revoked or has expired | Replace the CA |